**Routines and federated connections in Claude Tag**

A routine in Claude Tag can be refused when it sends a request with a federated connection from certain Slack channels. This can happen in a channel with a guest under the **Channel only** setting, or in a Slack Connect channel shared with another company, even when the bundle containing the connection is attached directly to that channel. If the routine is still refused, set it up in a channel that has no guests and isn't shared, and attach the bundle directly to that channel.